**Q: Our domain shows as verified in Claude. Where do I actually hook up our login provider?**

Connect your Identity Provider (IdP), the service your company uses to log in to third-party apps, from the admin settings. On a Team or Enterprise plan, an Owner or Primary Owner opens **Organization and access** at claude.ai/admin-settings/organization. In Claude Console, an Admin opens **Identity and access** at platform.claude.com/settings/identity, a page that appears only if you've worked with Sales to enable single sign-on (SSO) or completed a merge proposal.

In the **Authentication** section, click "Setup SSO" (or "Manage SSO") and follow the setup guide for your IdP. The flow ends with a prompt to Test Single Sign-on, which confirms there are no errors and the configuration succeeded. Then return to **Organization and access** for further options.